**Q: We reach our model through a gateway with a custom model ID, and Claude Code seems to assume the wrong context size. How do I correct that?**

Use the environment variable `CLAUDE_CODE_MAX_CONTEXT_TOKENS`. It overrides the context window size that Claude Code assumes for the active model, which makes it the way to correct the window for a gateway or custom model ID.

The override doesn't work identically in every setup. How it applies depends on how Claude Code resolves the model ID, so check how your ID is resolved before relying on the value.

Like other Claude Code variables, it can be set in your shell before you launch `claude`, which lasts for that terminal session, or under the `env` key of a `settings.json` file, which applies on every run.